Not every attestation in claude.ai Security posture is scheduled to expire. When the person recording the organization's standing on a control chooses to save with no end date, the attestation has none. Without that choice, Security posture counts 90 days forward from the save and assigns that day. The assigned day is the attestation's end date, identified as `review_date`.